Every ten seconds, a language-learning platform polls its lesson-building agent's session so that it can show teachers the cost as soon as the agent stops. The developer would like to drop the timer.

Claude Managed Agents (beta) delivers that number as an event. Immediately before a session goes idle, for any stop reason, it emits `session.usage`, a snapshot of cumulative usage that includes `list_cost`, the spend at public list rates. The event shows up on the session stream and in the events list, so it can be read live or looked up afterward.

The rule covers a session that hits its session budget, the optional hard spend cap: `session.usage` always comes directly before the `session.status_idle` event whose `stop_reason` is `budget_reached`. The handler can keep the latest usage event and display it when the idle event arrives.